**Which role can manage environments in self-hosted Claude Managed Agents**

Listing environments, reading them, and running sessions in them is open to callers with the `developer` or `user` role on a self-hosted Claude Managed Agents server. Those callers are otherwise confined to their own agents, skills, sessions, vaults, and memory stores. Creating, changing, or deleting an environment, creating its keys, or viewing and modifying everyone's resources of those five kinds takes either the server API key or the `admin` role.